Claude for Word still needs to be activated by each user after an organization admin deploys it through the Microsoft 365 Admin Center. The menu path depends on the platform. On Mac, the user activates the Claude add-in from Tools, Add-ins. On Windows, the path is Home, Add-ins. Once the add-in is active, the user signs in and can start working.